The `hiring-review` skill in Anthropic's employment-legal plugin (claude-for-legal repository) neither states nor stores the law. Its description says substantive rules, namely covenant enforceability, pay-transparency, salary-history limits and exemption criteria, "are researched per hire, not stored." Every jurisdiction-specific rule is to be researched and cited when the review happens. The skill calls offer letters "mostly boilerplate until they're not" and locates its own value in two places: the jurisdiction check and the restrictive-covenant check.